A logistics company wants an AI agent to reconcile shipping manifests, with the agent's commands running on machines that the team operates itself. The developer has started sketching a home-made loop that watches for new jobs and executes them.

Claude Managed Agents covers this with the `self_hosted` environment type, which is served by prebuilt workers. A worker is the process on your host that claims work from the environment's queue and runs the session's tools. It comes in two forms: the `ant` CLI worker, and helpers in the SDKs. The developer can use either one in place of the custom loop.

Managed Agents is in beta on both the Claude API and Claude Platform on AWS. Its beta header is `managed-agents-2026-04-01`.